**Where does the number for `version` come from when pinning a Claude Managed Agents session?**

The API hands it to you whenever you write the agent. Both `agents.create()` and `agents.update()` include a `version` field in their responses, and the best habit is to store it alongside the `agent_id`. In the Python SDK, with `agent` holding such a response:

```python
session = client.beta.sessions.create(
    agent={"type": "agent", "id": agent.id, "version": agent.version},
    environment_id=environment_id,
)
```

For an agent that already exists, call `GET /v1/agents/{id}` and read `.version`. That value is the current latest version. If the agent has changed since you last tested it, the number will be higher than the one you validated, which is why saving it with the ID at write time helps.